A lab results portal team accepted Anthropic's healthcare agreement yesterday, yet the confirmation email hasn't arrived at the address used for account setup. The developer has searched the spam folder twice. One of their workspaces is encrypted with a key the team manages itself.

That key can account for the silence. On Claude Models on Google Cloud (Anthropic managed), the Anthropic-run Claude API reached through a Google Cloud project, accepting the Business Associate Agreement (BAA) for HIPAA readiness normally triggers an emailed record of acceptance. When any workspace in the organization has a customer-managed encryption key (CMEK), Anthropic might not send that email. A single workspace with such a key is enough for this to apply.

The developer can get the document directly. After acceptance, the BAA can be downloaded from the **HIPAA compliance** card in the Claude Console.